Going without an Amazon S3 bucket is a decision made model by model, with AWS involved. Before using other models on Amazon Bedrock with no bucket, ask AWS, and do not carry over an answer given for Claude Opus 5.6. For Claude Opus 5.6, no bucket is needed if AWS confirms that zero data retention is on for it. Checking that model's data retention on Bedrock comes before setting up Enterprise Frontier Safeguards (EFS), which is in beta on the platform.